**Fast mode on Google Cloud's Agent Platform: models and versions**

Fast mode on Google Cloud's Agent Platform is the Claude Code option for faster responses at a higher cost per token, and on this provider it can be turned on for two models: Opus 5.6 and Fable 5.2. Each has its own minimum Claude Code release. Fable 5.2 needs v2.1.322 or later, and Opus 5.6 needs v2.1.354 or later. One exception applies: Opus 5.6 stays at standard speed on Agent Platform when it is used in the Code tab of Claude Desktop.